The Cardboard plugin for Claude, an AI video editor, lists a set of tools for handling and analyzing media. Four have "media" in the name: `list_media`, `probe_media`, `download_media` and `matte_media`. Two begin with "detect": `detect_scenes` and `detect_silence`. The others in this group are `capture_web_page`, `caption_from_transcript`, `filmstrip`, `grab_frame`, `look`, `measure_loudness` and `process_audio`. All appear under Tools on Cardboard's Claude marketplace page.